`temperature`, `top_p` and `top_k` meet two kinds of refusal from newer Claude models on API version `2023-06-01`. The strict kind applies to Opus 4.7 and later: any request carrying one of these sampling parameters gets a 400, even when the value equals the default. The milder kind applies to Claude Sonnet 5.6, Claude Sonnet 5.5, Claude Sonnet 5 and Claude Haiku 5.5, which reject non-default values only. On `2026-10-21`, every model rejects all three.